`set-agent-hours` is a skill in MakeBox's AI Agents for GoHighLevel plugin, which is listed in the Claude plugin marketplace. It sets when a GoHighLevel AI agent may answer or follow up. The settings it covers include working hours, days off, the message sent outside hours, pauses after a person writes, and the time zone.